A letter-case slip in a tool name doesn't have to stop a Claude Sonnet 5.5 agent. If the only declared tool that fits a call to `bash` is `Bash`, the match is unambiguous, and the harness (the code that runs the model's tool calls) can accept it. Where it doesn't accept the call, it can return a `tool_result` with `is_error: true` stating the exact expected name. Both options fall under tolerant tool-call handling.